An engineering manager's product depends on an officially recommended add-on to the Model Context Protocol (MCP). He wants to know who looks after it from day to day and who could withdraw it.

SEP-2133, created on 2025-01-21, splits governance of official MCP extensions into two levels. Each extension repository (a repository with the `ext-` prefix in the modelcontextprotocol GitHub organization) has a set of maintainers appointed by the core maintainers. They are identified in the repository's MAINTAINERS.md, are responsible for the repository and the extensions in it, and handle day-to-day governance. The core maintainers retain ultimate authority over official extensions, including the ability to modify, deprecate or remove any extension.

For an extension in `ext-auth`, he would open that repository's MAINTAINERS.md to find the responsible people. SEP-2133 is a historical record, so the current MCP specification takes precedence.